**Steering and stopping: two kinds of spending control**

Spending controls on Claude Platform fall into two classes, separated by whether the model knows about the number.

A *steering* control is visible to Claude. The task budget, a beta feature that is not available on every current model, gives the model a token allowance for a task, and the model paces its work against it. That pacing makes it the budget control that reduces what each task costs. It is also advisory: the model is guided by the figure but is not halted on reaching it, so adherence has to be verified on the workload in question.

Steering has a price. In Anthropic's coding measurements, tightening the budget cost a few points of pass rate while cost per task dropped by a much larger share. The loss in pass rate grows with each further tightening, and very tight budgets can produce refusal-like behavior. These results are directional, and per-model figures change with each model release.

A *stopping* control makes no individual task cheaper. Its job is to bound the damage when spending runs away, and the platform provides it at several scopes:

| Control | Scope | Behavior |
|---|---|---|
| Managed Agents session budget | One session | Hard dollar stop |
| Workspace spend limit | A whole workspace | Final backstop for that workspace |
| Organization spend limit | The organization | Covers usage that the Default Workspace limit can miss |

The last row matters for anyone working in the Default Workspace. There, the workspace spend limit can fail to count some usage, Managed Agents sessions being one example, and the organization's spend limit is the control that covers it.